Correctness and completeness outrank speed once an orchestration mode (default fan-out to parallel subagents) starts in Anthropic's Python example for the Claude API. Thoroughness does not mean filling every slot, though: the model is told to size a workflow by how the problem naturally divides. Both instructions sit in `MODE_ENTER`, a mid-conversation system message for supporting models and platforms:

```python
MODE_ENTER = (
    "Orchestration mode is on: optimize for the most exhaustive, correct answer rather than "
    "the fastest one. Use the Workflow tool on every substantive task, sized to the problem's "
    "natural decomposition rather than the maximum the tool allows. See the Workflow tool's "
    "description for standing consent, granularity guidance, and quality patterns. Work solo "
    "only on conversational or trivial turns."
)
```